A new hire has an afternoon to get an agent-based code reviewer running on his workstation and wants the prerequisites before he starts.

The pull request review crew in anthropics/claude-quickstarts needs Linux, Python 3.11 or later, git and an Anthropic API key. On a Mac, he would use a Linux virtual machine or container. Setup clones the repository, creates a virtual environment in `pr-review-crew`, installs the requirements and stores the key in `.env`:

```bash
git clone https://github.com/anthropics/claude-quickstarts.git
cd claude-quickstarts/pr-review-crew
python3 -m venv .venv && source .venv/bin/activate
pip install -r requirements.txt
python -m playwright install --with-deps chromium   # the demo's page tests need it
echo "ANTHROPIC_API_KEY=your-key" > .env
```

The Chromium install is there because the page tests in the project's demo need it. He also has to install `bubblewrap` from his package manager, since the crew runs agent commands and tests inside it.